A team lead has just installed the TestDino plugin from anthropics/claude-plugins-community and is writing a short note for his colleagues on what they can ask about milestones. The plugin's testdino-releases skill supplies four examples of good requests:

- list releases in a project
- show details for release MS-12
- create a sprint or iteration release
- update release dates or status

Each one matches a tool that the skill covers. Listing goes to `list_releases`, and showing details goes to `get_release`, where `MS-12` is a counter-style ID accepted as the `releaseId`. Creating a sprint or iteration release uses `create_release`, and changing dates or status uses `update_release`. His colleagues can start without knowing the `projectId`, because the skill tells Claude to call `health` when that value is not known.